Installation settings and shares are distinct resources in the Claude Enterprise Plugins API, separated by who owns the plugin. Installation settings say who can use an organization-owned plugin, and the API can read, set and remove them. Shares show who a member has shared their own plugin with, and the API can only read them, through one endpoint:

```http
GET /v1/organizations/plugins/{plugin_id}/shares
```